**My plan: have Claude write Python that downloads a CSV from a public URL, installs one extra parsing library, and summarizes the data, all via the code execution tool. Any problem?**

Two steps of that plan fail, for the same reason. The Claude API's code execution tool runs code in an isolated, fully sandboxed container that has no internet access. The download can't happen because the code can't reach the URL, and the install can't happen either: no packages can be added at runtime, so the pre-installed libraries are all there is. Rework the plan around those limits. CSV is a supported upload type, so upload the file instead of fetching it from inside the container, and have Claude parse it with something already present, such as pandas.